ChatPlace, an AI growth platform for Instagram creators built on Claude, has time and revenue results that come from its active creators' own reports. In Anthropic's case study of the company, those creators said they save 15-20 hours per week across content production and the management of direct messages (DMs). They also reported revenue increases of 15-40%, attributed to consistent posting and faster response to leads.